**Q: For `user.tool_confirmation`, `tool_use_id` is the `sevt_` event id, right?**

Yes. In Claude Managed Agents, `user.tool_confirmation` is the event that a client sends to answer a tool approval, and its `tool_use_id` is the `sevt_...` id of the `agent.tool_use` event. Take it from `stop_reason.event_ids`. When a tool such as bash needs approval, the session emits `session.status_idle` with this stop reason and waits:

```
stop_reason: { type: "requires_action", event_ids: [...] }
```

The ids in that list are the ones to answer. The setup guide for the assistant-ui quickstart in anthropics/claude-quickstarts lists this among its gotchas, stressing that the id is the event id.